A spreadsheet add-in shows its agent's replies live, and the developer wants tool activity to appear the same way. He adds a guessed event name for tool calls to the stream request, and the stream now fails with a 400 that mentions `event_deltas`.

Claude Managed Agents (beta) uses the `event_deltas[]` query parameter to choose which event types get a live preview on a stream connection. It accepts exactly two values, `agent.message` and `agent.thinking`. Anything else is rejected with a 400, and tool use is never previewed in any case.

Removing the guessed value clears the error. To request both supported types, repeat the parameter once per type:

```
GET /v1/sessions/{session_id}/events/stream?event_deltas%5B%5D=agent.message&event_deltas%5B%5D=agent.thinking
```

A request with more than 100 values also returns a 400, which is worth knowing if code appends the parameter in a loop.